Ingrid's cleanup script at an energy analytics firm switches off unused Claude API keys. When a call fails, it prints only "403", which leaves her unable to tell one refusal from another.

The Claude API's Disable API Key endpoint, `POST /v1/organizations/api_keys/{api_key_id}/disable`, reports a more specific reason in the response body, at `error.details.error_code`. It has two codes of its own:

- `api_key_requester_unconfirmed`
- `sandbox_egress_restricted`

Both arrive with HTTP status 403, so the status alone cannot separate them. Ingrid should log `error.details.error_code` and branch on its value. The first code means the API could not confirm that the request came from her organization. Her script still needs a default branch, because this endpoint, like any method, can also return the general HTTP errors.